A read-only Claude Tag Bundle Domain produces an error instead of a deletion confirmation. If the Bundle Domain named in `DELETE /v1/organizations/claude_tag/bundles/{bundle_id}/domains/{domain_id}` is read-only, the beta Delete Bundle Domain method of the Claude API answers with HTTP status 400. The response body then sets `error.details.error_code` to `domain_read_only`.